The `dpa-review` skill in Anthropic's claude-for-legal repository counts the issues in a Data Processing Agreement (DPA) review by colour, using 🟢, 🟡, 🟠 and 🔴. It fixes the rating for one situation in advance. If there is an international data transfer and the transfer mechanism is missing, the issue is rated red (🔴). The skill gives its reason directly: "there is no lawful transfer mechanism."